Verifying changes is an implementation best practice for the Claude API's text editor tool (`str_replace_based_edit_tool`), which Claude uses to view, create and edit files in your environment. After Claude has changed a file, confirm the result by running tests or by checking that the code still works as expected. For a Python file, one such check is parsing it for syntax errors.